Checking the balances in TRES against on-chain sources, then reviewing and resolving any balance gaps, then configuring and running the cost basis calculation: that is the middle stretch of a full TRES Finance onboarding. The three stages are named Validate Balances, Reconciliation and Cost Basis, and they are steps 3, 4 and 5 of the roadmap in tres-onboarding, a skill of the TRES Finance plugin for Claude Code.